**Code review: updating instructions in a cached Claude API agent loop (Python)**

The harness under review needs to give its agent a new rule in the middle of a session. The submitted change was:

```python
system_prompt += "\nRun the tests before each commit."
```

**Finding: this discards the prompt cache.** Caching on the Claude API relies on a matching prefix, and editing the system prompt mid-session invalidates it.

**Requested change.** Keep `system_prompt` constant and add the rule to the message list:

```python
messages.append({"role": "system", "content": "Run the tests before each commit."})
```

This is a mid-conversation system message. It works only on supporting models and needs no beta header there. Because it is appended to `messages[]`, the cached prefix stays intact.

**The author asked why a user message would not do.** The role changes how the text is treated. A model that supports the feature handles a `system` message in `messages[]` as an operator-authority instruction, which is what a rule from the harness is, and not as something the user typed.

**Fallback.** If the harness also targets a model that lacks mid-conversation system messages, that path should send the rule as a text block in the user turn:

```python
reminder = "<system-reminder>Run the tests before each commit.</system-reminder>"
```

**Related note on breakpoints.** A cache breakpoint marks a point up to which the prompt is cached. With the system prompt now static, place one explicit breakpoint on that system prefix. Let top-level automatic caching cover the conversation tail, wherever automatic caching is available. That pairing is the recommended placement for multi-turn agents.